How much of Claude Managed Agents should run on your own infrastructure? If only the agent's tool calls need to execute there, and Claude can stay on Anthropic's side, the matching feature is self-hosted sandboxes. If you intend to host the API, the agent loop and the storage as well as the sandboxes, which is the entire service, the feature is named Self-hosted Claude Managed Agents.